**What the abbreviation LLM stands for, and an example of one**

The letters LLM are short for "large language model." These systems come up in the study of generative AI, the type of artificial intelligence that creates new content instead of only analyzing what already exists. Concepts discussed alongside them include context windows and emergent capabilities. For someone who wants a concrete example of the category, Anthropic's Claude is one: Claude is an LLM.